**Q: I hooked Claude Cowork up to our OpenTelemetry collector and events are arriving, but I can't see what people typed or what Claude answered. Did I break something?**

That is the expected default. In current versions of Claude Desktop, Cowork's OpenTelemetry events carry only metadata, and prompt text, Claude's responses, and tool inputs are off.

To include them, turn on content capture with the `otlpContentCapture` device policy, which you deploy with your device management tool. The policy affects Cowork sessions started from Claude Desktop; sessions started on the web or in the mobile app stay metadata only. If you enable content capture, route events through a collector that meets your organization's policies for logging that content. This monitoring is available on Team and Enterprise plans.